**Answering several held tool calls on Bedrock**

When more than one tool call needs your approval, don't bundle the answers together. With the Claude Managed Agents beta on Amazon Bedrock, a client that approves, say, two held calls sends two separate requests. Calls can be held under the `auto` and `always_ask` permission policies, which are the defaults for the agent toolset and MCP toolsets there. The rule to build into the client is one request for each confirmation.